**Q: I assumed a team roster is just names next to tasks. Does a roster for a team with an AI agent need more than that?**

It carries more detail. The roster prompt in Claude Academy's course "Building Effective Human-Agent Teams" asks the AI to spell out four things for every job:

```
For each job, say who leads (a named person or the agent) and who drafts or prepares. Add how often it runs and how the work gets checked.
```

Leading and drafting are listed separately, and the lead is either a specific named person or the team's shared AI agent. Each job also records its frequency and the way its work is checked. A roster with only names and tasks is missing most of those details.